**Q: New to this, sorry. If one of my Binder Gauntlet batch jobs crashes, is Claude Code supposed to just retry it?**

Not unchanged. The Binder Gauntlet cluster guide (anthropics/life-sciences) has a rule called "On failure, change something," which you paste into your first message. It tells the Claude Code session to read two things: the Job's status reason, such as `DeadlineExceeded`, `OOMKilled` or a non-zero exit, and the tail of the log. The session then says in one line what went wrong and what will be different, and only after that resubmits. The rule closes with "Never the same command into the same failure."